**Length of the secondary endpoint list (NIH/FDA clinical protocol template)**

The NIH/FDA clinical protocol template, an asset of the clinical-trial-protocol skill in Anthropic's anthropics/healthcare repository, recommends that a protocol's list of secondary endpoints be short. Its reason is statistical. After appropriate correction for multiplicity, meaning the adjustment made when several endpoints are tested, the chance of demonstrating an effect on any secondary endpoint becomes increasingly small as the number of endpoints increases.